**Why does my Claude error mention Azure AI Foundry?**

*I call Claude through Microsoft Foundry, yet my 400 talks about "Azure AI Foundry requests." Am I hitting the wrong service?*

The two names refer to the same platform: in this message, "Azure AI Foundry" means Microsoft Foundry. Here is the full text of the 400 `invalid_request_error`:

```text
The `fallbacks` parameter is not supported for Azure AI Foundry requests.
```

Your request included `fallbacks`, the parameter for server-side fallback. That beta feature has the API retry a refused request on another model, and it isn't available on Microsoft Foundry. Remove the parameter, then handle refusals with client-side fallback or a retry that you write yourself.